Arjun, a database administrator, is adding a Python program to a Claude Code plugin so that it can reach a PostgreSQL database. The program is launched by a command, and he needs to get a username and password to it.

An MCP (Model Context Protocol) server configured with `command` and `args` like this is a stdio server. The authentication reference in the plugin-dev toolkit's mcp-integration skill says to pass credentials to stdio servers through environment variables, using the entry's `env` object:

```json
{
  "database": {
    "command": "python",
    "args": ["-m", "mcp_server_db"],
    "env": {
      "DATABASE_URL": "${DATABASE_URL}",
      "DB_USER": "${DB_USER}",
      "DB_PASSWORD": "${DB_PASSWORD}"
    }
  }
}
```

Each user sets the values in their own shell:

```bash
export DATABASE_URL="postgresql://localhost/mydb"
export DB_USER="myuser"
export DB_PASSWORD="mypassword"
```

Arjun's entry contains only variable references such as `${DB_PASSWORD}`, so the password is not written in the configuration.